**Worked example: two drawings and a price-break sheet**

Suppose an estimator forwards Claude an email with three attachments: a PDF drawing, a phone photo of a marked-up print for a second part, and a spreadsheet. The customer-inquiry-intake skill in the Claude for Manufacturing plugin reads a request for quotation (RFQ) in whichever shape it came, including portal exports and forwarded threads, and moves the specifications, quantities and dates into one consistent intake form.

**One inquiry.** Claude opens a single inquiry with two line items. If the two parts are wanted on different dates, each line keeps its own date and quantity, since such differences within a package are legitimate. Had the email revised an earlier RFQ, Claude would link it to that one instead of duplicating it.

**Quantities.** The spreadsheet asks for the first part at three price breaks. All three stay on the form, and Claude does not average them, just as it would not average a quantity range. Setup cost amortizes across quantity, which is why unit price falls as volume rises.

**The drawings.** Claude goes callout by callout, capturing each dimension and tolerance with its view and zone, the datums as the drawing identifies them, and each key characteristic by its label. Every `specs` entry gets a `reading_basis`, which records how it was read: `printed_callout`, `general_note`, `from_text` or `unreadable_flagged`. Say one feature has no callout while the drawing states a general tolerance. Applying that tolerance is reading, and Claude cites the note beside the feature. It never fills in a tolerance because that value is typical.

**Sources.** Each extracted field names its file and page. The skill's reasoning is that an estimator who cannot trace one number will re-derive all of them.